`web_search` and `web_fetch`, the two web tools in the `agent_toolset_20260401` toolset of Claude Managed Agents, are absent from the outcome grader. The grader does its work with neither one, so it can't look up pages with the first or read a URL with the second. Enabling them in the agent's `configs`, or setting `allowed_domains` for them, affects the agent and gives the grader no web tool.